A head of research questions the workload: why make so many figures when, in his experience, only a handful end up in the finished document? He suggests treating the rest as spares.

In the initiating-coverage skill from Anthropic's anthropics/financial-services repository, there are no spares. Task 4 (Chart Generation) produces 25-35 charts and packages them in a zip file. Task 5 (Report Assembly) extracts them and embeds all of them in the final DOCX report, at appropriate locations throughout the document.

The reason is visual density. The report requires about one chart per 200-300 words, so every chart has a use. It either supports a specific analytical section or contributes to visual storytelling and page density. An optional chart, once created in Task 4, is embedded as well, because Task 5 places all the charts that were made.